An appliance-repair company turns technicians' Claude sessions into PDF case notes. The technicians share photos of wiring panels from their laptops, so the template reserves a picture frame for each one. Every frame comes out empty, and a line of text that nobody typed sits where the photo belonged.

Session transcripts from the Claude Compliance API omit images and other binary content. They contain user prompts, assistant responses and tool activity only. In a local session transcript, meaning one from a session on a user's machine, a placeholder `text` block appears where the binary content was omitted, and that is the stray line.

The developer should render the placeholder as a note such as "attachment omitted" instead of treating it as the technician's words. If the case notes need the photos, they have to come from wherever the technicians saved them.